The `prior-auth-review-skill/assets/` folder is where the Decision & Notification subskill of Anthropic's Prior Authorization Review Skill tells Claude to look for custom templates before generating letters. If a template file exists for the decision type, Claude is to read it and use it as the base. If there is none, the instruction is to generate a nicely formatted PDF using the placeholders defined in the template reference, `notification-letter-templates.md`.